**From 79 rejections to zero on Claude Haiku 4.5**

Rejected tool calls fell from 79 out of 100 to none when the same requests were run twice on Claude Haiku 4.5 (`claude-haiku-4-5`) in September 2026. Two things changed between the runs. The handwritten schema was replaced by one generated from the validator, the code that checked each call, and the tool's `strict` flag was switched from off to on. The comparison came from a Claude Academy demo of strict tool use in the Messages API, set at a fictional engineering consultancy called Meridian. Newer models may not produce the same numbers.